Felix maintains a desktop client that fetches long result sets one page at a time. His code wipes every saved page marker whenever a session ends, and a comment beside it cites the specification's advice not to "persist cursors across sessions."

Those markers are pagination cursors in the Model Context Protocol (MCP). SEP-2567 (created 2026-03-11, status Final) removes the session concept from the protocol, and this advice disappears with it, so Felix's session-end cleanup no longer has a session boundary to follow or a rule behind it. Dropping the advice is not a promise that an old cursor keeps working. SEP-2567 leaves cursor stability and snapshot consistency outside its scope, so Felix cannot rely on it for a guarantee about either one. The proposal is a historical record of the accepted design, and the current MCP specification holds the authoritative requirements.